**We added a second custom tool to our Claude Managed Agents agent through an update, and the first tool stopped asking for approval. No error anywhere. What happened?**

An update replaces the agent's `tools` list. If you resent the first tool without its `permission_policy`, the policy was silently reset to the default, `always_allow`. Include the field beside `input_schema` on every custom tool each time you send `tools`:

```json
"permission_policy": { "type": "always_ask" }
```

A related trap appears when code decides whether an update is needed at all. Reading the agent can return fields and defaults that you never sent, so compare only the fields that you set yourself.